In the policy of a replacement KMS key, `kms:GenerateDataKey` has to be allowed for Amazon S3. This applies when an Amazon S3 bucket used as customer-owned storage for Enterprise Frontier Safeguards (beta) moves to another key and its IAM roles came from your own tooling. The grant lets S3 Inventory deliver its daily reports. The key policy in the setup file from Anthropic already contains this permission, and the new key's policy needs to match it on this point.